A freelance developer named Tunde keeps a homemade spreadsheet of Model Context Protocol (MCP) libraries, filled in by reading source code and guessing which ones handle OAuth or sampling and which will still get patches next year.

His spreadsheet covers the gaps that motivated the MCP SDK tiering system in SEP-1730, a proposal created on 2025-10-29. At that time users had no standardized way to know which SDKs supported features such as OAuth, sampling or transports. Commitment levels for bug fixes, security patches and feature updates were unclear, and nobody could see when an SDK would support a new protocol version.

The proposal answered with three tiers based on measurable criteria, so Tunde can read an SDK's tier as a statement of feature support and maintenance. SEP-1730 is a Final, historical record; the current MCP specification and changelog govern later changes.